**Reusing another platform's profile values on Linux in Claude Desktop on 3P**

An administrator who already has a profile generated for another platform can reuse it for Linux devices, even though its arrays and objects may be JSON encoded as strings. Claude Desktop on third-party (3P) accepts that string form on Linux. The normal form there is a native JSON array or object, because the managed configuration lives in an actual JSON file, `/etc/claude-desktop/managed-settings.json`.